At a small architecture studio, the office manager updates the Ubuntu workstations on a regular schedule. She has just put Claude's app on them and dislikes the thought of tracking a separate update routine for one more program.

No separate routine is needed. Claude Desktop for Linux, in beta as of June 30, 2026, is installed by adding Anthropic's apt repository and running:

```
sudo apt install claude-desktop
```

Apt is the package manager on Ubuntu and Debian. Anthropic says that after this installation, updates to Claude Desktop come with the regular system package updates. When she runs her usual round of package updates on each workstation, new versions of the app arrive along with the rest. This applies to the beta on Ubuntu and Debian, on x64 and arm64.